# Minimal and Recommended Manifests for Claude Code Plugins Compared

The manifest reference in Anthropic's plugin-dev plugin shows `.claude-plugin/plugin.json` at different levels of detail. Two of them are the minimal manifest and the one recommended for distribution.

The minimal manifest is the bare minimum for a working plugin and holds only `name`:

```json
{
  "name": "hello-world"
}
```

It relies entirely on default directory discovery. When Claude Code loads components, it begins with the standard locations `./commands/`, `./agents/`, `./skills/`, `./hooks/hooks.json` and `./.mcp.json`. Afterwards it scans custom paths from the `commands`, `agents`, `hooks` and `mcpServers` fields, and this manifest sets none of them.

The recommended manifest adds metadata for distribution:

```json
{
  "name": "code-review-assistant",
  "version": "1.0.0",
  "description": "Automates code review with style checks and suggestions",
  "author": {
    "name": "Jane Developer",
    "email": "jane@example.com"
  },
  "homepage": "https://docs.example.com/code-review",
  "repository": "https://github.com/janedev/code-review-assistant",
  "license": "MIT",
  "keywords": ["code-review", "automation", "quality", "ci-cd"]
}
```

Neither example sets a component path field, so the difference between them is the seven extra metadata fields: `version`, `description`, `author`, `homepage`, `repository`, `license` and `keywords`.

More fields bring more of Claude Code's load-time validation into play. Both files must be valid JSON with correct field types and a validly formatted `name`. The semantic versioning check on `version` and the validity check on URLs apply only when those values are present, as they are in the recommended example. Validation also requires paths to be relative with a `./` prefix, and its component level confirms that referenced paths exist, that hook and MCP configurations are valid, and that no circular dependencies occur.